`clear_at: "next_user_message"` marks a Claude API system message in `messages[]` as turn-scoped. It is the cache-preserving replacement for injecting a reminder on one request and deleting it on the next, a pattern that invalidates the prompt cache. The message stays in the transcript. The beta header is `mid-conversation-system-clear-at-2026-08-21`. Model support matches mid-conversation system messages: Claude Opus 4.8, 5, 5.5 and 5.6, Fable 5, 5.1 and 5.2, Mythos 5, 5.1 and 5.2, Sonnet 5.5 and 5.6, and Haiku 5.5.